**We have 35 cost codes. One request or several?**

*Our projects carry a cost-code tag, and I'd love to pass all 35 values as a filter in a single Usage and Cost Analytics API call. Will that fly?*

No, it will return a `400` error. One request can filter by 20 tag values at most, counted in total across the request. Send fewer values in each request instead. For 35 codes, one request with 20 values and another with 15 keeps both within the limit.

Exactly 20 values is allowed, and the error starts when you exceed that number. Filtering by project tag is part of the beta for reports by project and project tag, whose header is `analytics-usage-cost-2026-08-24`.